Three situations call for three different client setups in the Claude API TypeScript SDK. Working locally, a developer lets the environment supply credentials and passes nothing: `new Anthropic()`. If the program must inject one specific key, and only then, it passes `{ apiKey: "your-api-key" }`. If the key is not scoped to one workspace, it passes `{ defaultHeaders: { "anthropic-workspace-id": "wrkspc_..." } }`. In every case the settings go to the same place, the constructor of the `Anthropic` class.